**I can see our groups but not who's in them**

*Building an inventory with the Claude Compliance API. My key has `read:compliance_org_data`. Groups are organization data, so shouldn't their members be as well?*

The scopes draw the line between a group and its membership. On a Compliance Access Key, `read:compliance_org_data` reads organization metadata, meaning names, types, roles, and groups. It also reads the effective settings in force for organizations under the parent organization. User listings and group membership fall outside it and require `read:compliance_user_data`.

Adding that second scope means creating a new key, because scopes are immutable, and then deleting the old one. Be aware that `read:compliance_user_data` also opens every chat, file, project, and session transcript in the organizations that the key covers.